**We build the `tools` array fresh for each turn, with only what that turn needs. Any trouble with async tool calls?**

Yes, that pattern can produce a 400 error. With async tools on the Messages API, a call becomes async when your application answers it with a `tool_result` whose `status` is `"running"`. From then on, that tool's definition has to appear in every later request of the conversation. The requirement doesn't end when the final result is sent.

For example, if `run_tests` was answered with a running result early in a conversation, a request many turns later still needs the `run_tests` definition, even though the tests finished long ago. Have your per-turn filter track which tools were answered this way and always include them.